**Drift and stability in Zoom Virtual Agent integrations**

Drift, in the sense used by the Zoom plugin's virtual-agent skill, is the gap that opens when a product's names and patterns change while older material keeps the earlier forms. The plugin is a partner-built Claude plugin in the `anthropics/knowledge-work-plugins` repository, and its "Versioning and Drift" reference gives a concrete case. Zoom's product and current docs say "Virtual Agent", yet the sample repo still carries the legacy terms "virtual-assistant", "liveSDK" and `ZMLiveSDKWebviewController`.

The reference pairs this observation with a stability strategy of three recommendations.

First, SDK calls should be wrapped behind readiness gates. A readiness gate is a check placed in front of a call so that the call goes ahead only once things are ready.

Second, bridge constants should be centralized. The stated purpose is that command and event renames are isolated: when those names are defined in one place, a rename touches that place rather than every use across the integration.

Third, a fallback path for legacy keys belongs in the code only where backward compatibility is required. The recommendation is conditional. It permits fallbacks when that requirement exists and does not call for them elsewhere.

The second and third recommendations both concern names that change over time. Centralized constants contain the effect of a rename, and the condition on fallbacks limits how much legacy handling an integration carries.